The team behind a board-game companion app has uploaded a rulebook PDF to Claude from Ruby and holds the object that the upload returned. Typing the file's ID into the text of a question was their first idea, but they want the proper way to put the rulebook in front of the model.

Files uploaded through the Claude Files API are referenced with a content block, which is one element of a message's `content` array. For a PDF, the block's type is `"document"` and its source names the file by ID. In the Anthropic Ruby SDK (1.64.0 or later, no beta header), where `file` is the result of `client.files.upload`:

```ruby
{ type: "document", source: { type: "file", file_id: file.id } }
```

The outer `type` is `"document"`, and the inner `type` is `"file"`. This block goes in the user message passed to `client.messages.create`.